To view health data where the internet doesn't work, a facility manager takes the site's Excel file and drags it into a light HTML dashboard, with no coding and no connection needed. Individual patient records are not used: only aggregate facility figures go in. Those figures are loaded locally, are not transmitted externally, and are not kept on Claude's servers. This drag-and-drop workflow is the one the International Rescue Committee built with Claude.